**`gen_ai.usage.input_tokens` is a cache-inclusive figure**

`gen_ai.usage.input_tokens` reports input tokens on OpenTelemetry spans from the Claude API and the Anthropic SDK, and the number includes prompt cache activity. Tokens read from the cache and tokens written to it are both inside the value. The cache usage attributes must not be added to it when totalling tokens, since that would count the cached tokens a second time.